**Q: How does Anthropic say attorney-client privilege is protected when lawyers use Claude Cowork?**

Anthropic's position, given in the CIO FAQ of its Claude for legal adoption roadmap, is that privilege protection rests on access control and data handling. It points to three things. Connectors in Claude Cowork honor the access controls already configured in the firm's DMS (document management system) or matter management system. Anthropic does not train on customer data. Enterprise plans support custom retention.

The FAQ also describes a role for the firm itself. Firms working with privileged content typically pair these measures with firm-defined policies on which matters and which document types can be processed.